Writing a test plan for a farm-management suite, a QA engineer needs to see what correct behaviour looks like when Claude declines a request. The suite has a chat helper, a live streaming advisor, and an overnight bulk job, and prose descriptions alone have not told him what output to expect.

Claude Platform's refusals and fallback examples suit this need, because they show refusal handling in use with a sample and its result. Four cases are covered. "Retrying a refused request on another model" detects a refusal in your own code and moves the conversation to a second model. "Streaming a response with server-side fallback" marks where another model takes over a streamed response. "Recovering from a rejected fallback credit retry" handles a credit token that the API rejects. "Retrying refused batch requests" resends refused requests to another model in a second batch. He can compare each result with the suite's output.